A developer used to setting a thinking budget by hand with `budget_tokens` is working with extended thinking, the manual mode of earlier Claude models. On Claude Opus 5 (`claude-opus-5`) the division of labor is different. The amount of thinking is the model's decision, and the developer's lever is effort, a parameter that is `high` by default on the Claude API. This arrangement is called adaptive thinking.